On Monday a help desk technician gets a cluster of tickets. On laptops that skipped recent updates, Claude can't read web pages, its shell commands reach nothing, and its browser opens no site. The cause is a new `allowedEgressHosts` list, the egress allowlist of Claude Desktop on third-party (3P), that holds only these entries:

```json
[
  { "host": "*", "tools": ["WebFetch"] },
  { "host": "$packageManagers", "surfaces": ["claude", "code"] }
]
```

Claude Desktop versions before 20.3155.0 ignore object entries and `$packageManagers`. With nothing else in the list, they read it as empty, so shell commands and Web Fetch in the Claude tab reach no host, and the built-in browser stays closed to Claude. Such entries should be added only after devices run 20.3155.0 or later. A list delivered by the Enterprise Admin Console behaves differently, because the console sends earlier versions no objects.